An IT administrator, Gareth, starts receiving tickets the morning after updating his company's Claude Code managed settings. Several engineers report that their personal info bars at the bottom of the interface vanished, and none of them saw a message explaining why.

Gareth had set `allowManagedHooksOnly`. When an organization sets it in managed settings, a user's custom status line (the bar that displays the output of the user's script) disappears without warning. From then on, a status line can only come from a `statusLine` value in those managed settings.

If he wants to keep the setting and still give engineers a bar, Gareth defines `statusLine` in the managed settings, with `type` set to `"command"` and `command` pointing to a script path or an inline shell command. Users whose status line vanishes unexpectedly should ask their administrator whether `allowManagedHooksOnly` applies to them.